Two requests can hold the same data and still miss Claude's prompt cache if that data is written out in a different order, since one reordered JSON key changes the prefix bytes. The cause is non-deterministic serialization. In Python code that assembles Claude API prompts, look for loops over a `set` and for `json.dumps` calls that lack `sort_keys=True`. The cure is to make the output deterministic, which for a dictionary looks like this:

```python
text = json.dumps(d, sort_keys=True)
```